**Reading the history of a Managed Agents session on Amazon Bedrock**

To see what has happened in a Managed Agents session running on Amazon Bedrock, you need that session's events in sequence. The API delivers them in an array named `data`, sorted on the `processed_at` value of every event. The call that produces this array is the beta List Events endpoint, `GET /anthropic/v1/sessions/{session_id}/events`. Put the session's ID in place of the `session_id` path parameter.